**My company buys through Microsoft, and I keep seeing model names with an `anthropic.` prefix. Is Claude Fable 5.1 on Microsoft Foundry, and do I need that prefix?**

It is on Microsoft Foundry, and the ID there has no prefix. Only the two Amazon Bedrock options use one. Claude Fable 5.1, a legacy model, runs on seven platforms:

| Platform | Model ID |
| :-- | :-- |
| Claude API | `claude-fable-5-1` |
| Microsoft Foundry | `claude-fable-5-1` |
| Claude Platform on AWS | `claude-fable-5-1` |
| Claude Models on Google Cloud (Google managed) | `claude-fable-5-1` |
| Claude Models on Google Cloud (Anthropic managed) | `claude-fable-5-1` |
| Amazon Bedrock | `anthropic.claude-fable-5-1` |
| Amazon Bedrock (bedrock-runtime) | `global.anthropic.claude-fable-5-1` |

Claude Platform on AWS is listed separately from Bedrock and takes the plain ID.